**Dreaming in Claude Managed Agents: which header, and is the header all I need?**

The beta header is `dreaming-2026-04-21`, and it isn't enough by itself. As announced on May 6, 2026, dreaming is a research preview that sits behind that header, and developers also need to request access to use it. Dreaming is the Claude Managed Agents feature that reviews an agent's past sessions and memory store, then produces a reorganized memory with duplicates merged and stale entries replaced. Note that the date in the header name, 2026-04-21, differs from the date of Anthropic's changelog announcement.